Eligibility of the computer use tool covers both zero data retention (ZDR) and HIPAA readiness. Computer use is Claude's tool for operating a desktop by screenshot, mouse and keyboard. The eligibility applies to `/v1/messages` requests that use the `computer` toolset or tool. ZDR comes with a caveat: restrictions apply to Covered Models. The tool is client-side, which means that screenshots and files are captured and stored in the developer's own environment, not by Anthropic. Anthropic processes the screenshot images and action requests in real time as part of the API call.